**When did Anthropic's Developer Console start showing spending and limits, and which screen had what?**

Both appeared on June 27, 2024, spread over three new tabs in the Developer Console.

The Usage and Cost tabs showed API usage and billing. The figures were broken down by dollar amount, by token count, and by API keys, so a developer could look at consumption in money or in tokens and relate it to keys.

The Rate Limits tab had a separate job: it displayed your current API rate limits. A question about what had been used or billed belonged in Usage and Cost, while a question about the limits in force belonged in Rate Limits.